An immunologist finds a small group of "cells" carrying markers of two unrelated cell types. Before announcing a new population, he wonders if two cells were simply captured together in his droplet-based experiment.

Doublet detection answers that question. It identifies and removes multiplets, meaning two or more cells in one droplet. According to the scverse QC guidelines in the single-cell-rna-qc skill of Anthropic's bio-research plugin, this step is always recommended for droplet-based data, whether or not anything looks suspicious. The tools named are scDblFinder, scrublet and DoubletFinder. The skill's QC workflow does not perform doublet detection itself; the guidelines list it among the advanced considerations outside that workflow. He therefore runs one of the three tools on his dataset and checks whether the unusual group remains once multiplets are removed.